After pushing custom-built container images to the company registry so that they work with the outbound gateway, a car-dealership group's engineer notices that the deployment for the vehicle-inventory connector still names Anthropic's public images.

In a Docker Compose deployment of an MCP tunnel for Claude Enterprise, images built for a forward proxy are selected in `.env`. `PROXY_IMAGE` points to the `tunnel-gateway` build, which is the stack's proxy, and `TUNNEL_CLIENT_IMAGE` points to the `tunnel-client` build. Each value names a repository and a digest:

```bash
PROXY_IMAGE=<repository>@<digest>
TUNNEL_CLIENT_IMAGE=<repository>@<digest>
```

The engineer sets the variable for each image that was built and signs in to the registry on each host. This step applies only when images were built for a forward proxy. Images built on a release different from the one being verified have to be built again on the verified release.